**`model`, `speed`, and `effort` on `claude_code.cost.usage`**

`model`, `speed`, and `effort` are attributes of Claude Code's OpenTelemetry cost counter, `claude_code.cost.usage`. `model` is the model identifier, for example "claude-sonnet-5". `speed` is `"fast"` when the request used fast mode and is absent otherwise. `effort` is the effort level applied to the request: `"low"`, `"medium"`, `"high"`, `"xhigh"`, or `"max"`. It is absent when Claude Code sends no effort level, for example on a model that doesn't support effort.